Gaps in your team's Transcripts can open whenever traffic reaches an Enterprise Frontier Safeguards (EFS, beta) workspace on Claude Platform on AWS with the Compliance API disabled. Those requests might never get a Transcript in your storage, even once the API is switched on. To avoid that, confirm the API is on before the first request and leave it that way. Midway through EFS setup you shouldn't leave the Data retention page before saving, so use a second tab to look at the **Compliance API** toggle on the Compliance page (`platform.claude.com/data-controls/compliance`).